Choosing a setup for a concert venue's ticket-help chat has come down to a slide with three pass rates. The operations manager asks what each option would cost and how long fans would wait, and the slide has no answer.

Pass rate alone rarely answers the real question behind an eval on the Claude API, which is usually what quality is achievable at what cost and latency. The report should place performance beside quality for each variant (each model, prompt or configuration being compared), with absolute numbers first. That makes the quality-versus-cost and quality-versus-latency trade-offs visible instead of implied.

Each performance figure must also reflect the model under test and not the rig around it. Cost is derived from token counts in the response's `usage` block at the row's actual model rates, with judge spend kept apart. Latency times only the final successful request.